**Q: I know our public API needs rate limiting, but I haven't figured out the details. Should I hold off on Claude Code until I've written proper requirements?**

You don't need to work it all out before prompting. Ask Claude Code to interview you and produce the spec from your answers:

```text
I want to add rate limiting to the public API but haven't thought it through yet. Interview me until you could write the spec, then write it to SPEC.md.
```

Claude responds with multiple-choice questions about the parts you haven't pinned down. For rate limiting, those could cover per-user versus per-key limits, what happens to requests over the limit, and what's out of scope. The questions continue until your answers add up to a spec, which your prompt tells Claude to save as `SPEC.md`.